# Sample Pull Request Description: Applying a Prompt Audit for Claude Opus 5

*A model write-up, based on Anthropic's support-desk example.*

**Origin of the change.** These edits come from `/claude-api prompt-audit`, the Claude Code command that looks for prompt text and request code written for another model. It returns findings, a proposed diff, and a list of what it intentionally left as is, so reviewers are looking at a patch and not a replacement prompt.

**Blocking item.** The first of 10 findings is `budget_tokens` at `support_agent.py:10`. On Claude Opus 5 it returns a 400 error, which means the agent does not run against its own target model. The audit labeled it an outage; the remaining nine concern quality.

**Prompt hunk to review.**

```diff
-After any refund or escalation, verify twice before submitting: re-fetch
-the order, re-check every figure in your reply against the fresh lookup,
-and review the reply a second time for errors.
+Before submitting a refund or an escalation, re-fetch the order and confirm
+every figure in your reply matches the fresh lookup.
```

Verification survives this edit. The agent still fetches the order again and still compares its figures with the new lookup. What goes away is the "verify twice" wording and the second review of the reply.

**Intentionally untouched.** The audit left three things alone: the refund window, the tone requirement, and the quality bar. Reviewers should see no differences in those lines.

**Follow-up.** Text written for older models tends to turn up in tool descriptions and skills too, so those get the same review next.